# Worked example: reading the results of an unattended Claude Code run

A developer wants Claude Code to work overnight with nobody at the keyboard. On v2.1.319 or later, she puts this in `~/.claude/settings.json`, since a repository can't set either value for her:

```json
{
  "permissions": {
    "defaultMode": "auto",
    "denyInsteadOfPrompting": true
  }
}
```

Sessions now start in auto mode, where a background classifier checks actions such as shell commands and network requests. Anything that would still fall back to a permission prompt is denied. She starts a non-interactive `-p` run with `stream-json` output and reads the results the next morning.

Her run is one that emits `permission_denied` messages, and one of them carries the `decision_reason` "no approval surface in this session; permission request denied automatically". That wording points to the setting: the call needed approval and was refused automatically.

Claude is told about the refusal as well. Its denial text can open with "Permission for this tool use was denied. It requires approval, and this session has no approval surface". She missed nothing by being asleep, because this message is a report of a refused call. It was never a question held open for her, and the turn carried on.

A second run ended with `error_during_execution`. In auto mode with `denyInsteadOfPrompting` on, Claude Code ends the turn after 20 calls in a row that the classifier blocked or a safety check refused. The message for that case is "20 actions were refused and no work went ahead in between, so Claude stopped.", and `error_during_execution` is how a `-p` run reports such a turn.